**Worked Example: Following a Lead with Civic IQ on the Free Plan**

Suppose a company sells playground equipment to US local governments and has added Civic IQ to Claude from the Claude marketplace. It holds a free Civic IQ account, which includes RFP search, signal search and limited contact lookups. Requests are written in plain language, and Civic IQ answers by searching its government data.

*Step 1: Look for early discussion.* A salesperson asks, "Which agencies have discussed playground projects in public meetings?" This request draws on pre-RFP signals, which are projects that agencies talk about in public council and board meetings. Civic IQ's listing says these often appear months before a solicitation is published.

*Step 2: Check the solicitations.* The next request is, "Show open playground solicitations in this state." Civic IQ covers RFPs, RFQs and bids, and it can filter them by keyword, agency, state, agency type and status. This request uses three of those filters: keyword, state and status. Because past solicitations are searchable too, the salesperson can follow up by asking about earlier ones from a single agency.

*Step 3: Find the people.* With one agency chosen, the salesperson asks who makes decisions there. Civic IQ looks up decision-maker contacts by name and job title, though these lookups are limited on the free plan.

*Step 4: Verify.* According to the listing, results link to the source document so that every answer can be checked. The salesperson opens those links before acting on the lead.